# Test plan for a C# Managed Agents event loop

These cases check a loop that reads a Claude Managed Agents session stream (beta) through the C# SDK. Each gives an event sequence and the expected behavior.

1. **Ordinary finish.** Feed a `BetaManagedAgentsAgentMessageEvent`, then a `BetaManagedAgentsSessionStatusIdleEvent` with a stop reason other than `BetaManagedAgentsSessionRequiresAction`. The loop prints the blocks selected by `message.Content.Select(b => b.Value).OfType<BetaManagedAgentsTextBlock>()` and exits.
2. **Idle but unfinished.** Feed an idle event whose `StopReason.Value` is `BetaManagedAgentsSessionRequiresAction`. Reading continues.
3. **Idle diagnostics.** For any idle event, the log holds `idle.StopReason.Type.Raw()` and `idle.StopDetails`. The details are where a refusal can show.
4. **Termination.** A `BetaManagedAgentsSessionStatusTerminatedEvent` ends the loop.
5. **Session error.** After a `BetaManagedAgentsSessionErrorEvent`, `error.Error.Type.Raw()` is logged and the loop stays open for the idle or terminated event that comes if the session gives up.
6. **Truncated stream.** End the sequence with no finishing event. The client treats the turn as incomplete and signals a reconnect, for example with `new IOException("The stream ended before the turn did; reconnect.")`.
7. **Result before call.** Deliver a `BetaManagedAgentsUserCustomToolResultEvent`, then the custom tool call with that ID. The ID is already in the client's `HashSet<string>` of answered calls and absent from its approved calls, so the tool never runs.
8. **Throwing tool.** Make a custom tool throw. A `BetaManagedAgentsUserCustomToolResultEventParams` is still sent with `CustomToolUseID = call.ID`, `IsError = true` and text for the agent like `$"{call.Name} failed: {ex.Message}"`.
9. **Silent tool.** Return null, then an empty string. In both runs, `Content` holds a `BetaManagedAgentsTextBlock` reading "(no output)".